A curator inherits a batch of Synapse files from a colleague who left the lab. She needs to see how each one was labeled and described before she can decide what to fix.

Claude can fetch this through the Synapse.org connector, which retrieves the custom metadata of entities in Synapse, such as files and datasets. Once Synapse.org is connected to Claude, she asks about a file this way: "What are the annotations and metadata for file syn4553239?" For a dataset, the wording could be "Show me the custom metadata fields for dataset syn66364675." She substitutes the identifiers of her own items. Retrieval follows the access controls defined for each project, and some data require approval from Synapse's governance team before access.